**Three ways to declare an agent's tools in Terraform**

Three block types are available for equipping a Claude Managed Agents agent with tools through Anthropic's Terraform provider. They are named `agent_toolset_20260401`, `custom` and `mcp_toolset`, and all three are optional. Any server listed in `mcp_servers` must be referenced by an `mcp_toolset`, or it is rejected. These blocks are written as entries of the `tools` list on the `anthropic_beta_agent` resource.

```terraform
tools = [{ agent_toolset_20260401 = {} }]
```